An open-source maintainer of a charting library wants one-line fixes from her Claude Fable 5.2 agent, yet it keeps merging functions. Her system prompt, assembled from two templates, contains both of these lines:

```text
No drive-by refactors, renames or cleanups
```

```text
You are the owner and long-term maintainer of this codebase, and its design is up to you.
```

She assumed the first would restrain the second. A scope-limiting rule doesn't cancel the ownership sentence, however. In Anthropic's testing, Claude Fable 5.2 still consolidated duplicated code in more than half of runs when that no-refactors rule appeared earlier in the same prompt.

Her fix is to delete the ownership sentence. It should be left out wherever the user owns the code and wants it changed as little as possible. She should make the edit for new conversations only, because altering `system` on a resumed conversation can return a 400 error.